A buyer's legal team reviewing a target company's contracts needs a default list of points to extract from each agreement before tailoring that list to the transaction. Anthropic's claude-for-legal repository provides one in the Corporate Counsel plugin (corporate-legal), inside the tabular-review skill. What counts in a given deal is set by the reps in the purchase agreement and by the request list, so the default columns are meant to be extended or trimmed rather than worked through as a checklist. That default is the "M&A Diligence — Standard" schema, found in `references/ma-diligence-columns.md`.